`subscriptions/listen`, an RPC in the stateless Model Context Protocol (MCP) design of SEP-2575, gained a graceful completion result after that SEP became Final. PR #2953 defined the result for server-initiated graceful closure. It replaced the SEP's statement that a subscription has no natural completion result. Servers **SHOULD** send this result before closing the stream. Authoritative, up-to-date requirements appear in the current MCP specification.